Synthetic customer conversations, hundreds of pages at a time, are what a call-center training vendor generates for its role-play drills. The developer lets each client choose a model, and he needs to know which choices can return more than 128K tokens in one response.

On the Message Batches API, the `output-300k-2026-03-24` beta header lifts the output limit to 300k tokens for nine models:

- Claude Opus 4.6, Claude Opus 4.7, Claude Opus 4.8, Claude Opus 5 and Claude Opus 5.5
- Claude Sonnet 4.6, Claude Sonnet 5 and Claude Sonnet 5.5
- Claude Haiku 5.5

Those nine form the allowlist for his "extra long" option. Claude Opus 5.6, Claude Sonnet 5.6 and Claude Fable 5.2 are not on that list. The higher limit is a beta feature of batch requests; the synchronous Messages API limit for a model such as Claude Opus 4.6 is 128K tokens.